During a cleanup of unused workspaces in the Claude Console, one of them deserves extra care, even if nobody remembers creating it. Anthropic made it automatically, and archiving it would disable sign-in to Claude Code through Console billing for the whole organization. Archiving on Claude Platform is irreversible, so the step couldn't be taken back. The workspace in question is the one named **Claude Code**.